**New to Claude in Slack here. It says my conversation is too long to process. What am I supposed to do now, and is it different in a direct message?**

Start a new Slack thread. Claude Tag's "This conversation is too long for me to process" message means the old thread holds more than one session can take, so the work has to move. You can paste a summary of where the previous thread left off into the new one, though that step is optional.

In a DM, the message has a different ending: "Click *New Chat* in the top right to start a fresh session". Follow that instruction there, since retrying in the overlong conversation can't work.